# Worked example: one laptop, several AWS accounts, Claude Platform on AWS

An engineer has AWS profiles for several accounts and wants the Anthropic Terraform provider to touch only account `123456789012`. She has already created her first workspace in the AWS Console.

She starts with the four arguments that Claude Platform on AWS requires, then adds `aws_profile`. All values except `platform` are samples:

```hcl
provider "anthropic" {
  platform       = "aws"
  aws_region     = "us-west-2"
  aws_account_id = "123456789012"
  workspace_id   = "wrkspc_01AbCdEf23GhIj"
  aws_profile    = "ml-prod"
}

resource "anthropic_workspace" "research" {
  name = "research"
}
```

**Credentials.** The provider signs requests with the AWS credentials in the `ml-prod` profile. Without that line, it would take them from the default AWS credential provider chain. Either way, credentials from an account other than `aws_account_id` make the provider stop. Belonging to the right account isn't sufficient: the credentials also need the permissions in the platform's IAM policies.

**The new workspace.** Applying this configuration creates `research` in `us-west-2`, because `anthropic_workspace` uses the block's `aws_region`. To use `research`, she writes a second configuration and sets `workspace_id` in its provider block to the new ID.

**Reusing the pattern elsewhere.** With `platform = "bedrock"` (Claude Managed Agents on Amazon Bedrock), signing and the account check behave identically, but `workspace_id` becomes optional. There it names a Bedrock project, either an ID starting with `proj_` or `default`, which applies when the argument is omitted. Claude Models on Google Cloud (Anthropic managed) requires a workspace ID, as Claude Platform on AWS does.